**Choosing an MCP connector version by capability**

Start from what the application needs from the Claude API's beta Model Context Protocol (MCP) connector. If it needs images returned by MCP tools, only `mcp-client-2026-11-21` delivers them, apart from images the API leaves out. If it needs to pin a server's tool list so that the list stays fixed during a conversation, both `mcp-client-2026-11-21` and `mcp-client-2026-09-15` work, though the latter has no image support. The header offering neither pinning nor images is `mcp-client-2025-11-20`.